`build-report.mjs` has exactly one trusted location: the Claude API skill's extracted directory, displayed as "Base directory for this skill" when the skill loads. An agent building a Claude app eval never searches the user's project for that file, never copies one into the project to run it, and never executes a same-named file found elsewhere. A report builder runs unattended every round under the user's standing approval. The skill directory lies outside the project, so a write there still goes through a permission prompt rather than landing silently in the working directory.